An aquarium maintenance app inherited terse tool names such as `log_reading` and `adjust_unit`. Its developer assumes she must rename everything before Claude could locate the right tool for a question about salinity.

Names are only one of four things that the tool search tool on the Claude API examines. Both variants, regex (`tool_search_tool_regex_20251119`) and BM25 (`tool_search_tool_bm25_20251119`), also search tool descriptions, argument names and argument descriptions. They work on Claude 4.5 and later models, such as `claude-sonnet-5-6`.

```json
{
  "name": "log_reading",
  "description": "Record a water test for a tank",
  "input_schema": {
    "type": "object",
    "properties": { "salinity": { "type": "string" } },
    "required": ["salinity"]
  },
  "defer_loading": true
}
```

Here the word "salinity" appears as an argument name and "water test" appears in the description, so both are searchable text. `defer_loading: true` keeps the tool out of context until Claude discovers it.